# Cost review: a follow-up message that ran no search still paid for search results

A team running a travel-advice chatbot on the Claude API gave Claude the web search tool, which retrieves current web content and cites its sources. They budgeted only the per-search fee and later reviewed why their estimate fell short.

**What the estimate got right.** The Claude API charges $10 USD per 1,000 searches, so the three successful searches in a typical opening turn cost $0.03. A fourth search that failed with an error added nothing, because failed searches are not billed. One search returned many more pages than the others and still counted as a single use.

**What it missed.** The fee is one of two parts. The content that searches generate is also charged at standard token rates, and search results count as input tokens at two points. Results from the first search were input while Claude ran the second and third searches in that turn. They were input again when the traveler asked a follow-up question in a later turn, even one where Claude did not search.

**How the team now measures it.** A Messages API response reports both parts in its `usage` object. A response with one search looks like this:

```json
{
  "usage": {
    "input_tokens": 6039,
    "output_tokens": 931,
    "server_tool_use": {
      "web_search_requests": 1
    }
  }
}
```

The team's dashboard multiplies `web_search_requests` by $0.01 and adds that amount to the token charges, since web search usage is charged on top of token usage. It then sums both parts over the whole conversation instead of over the first turn alone.